Restoring a classic motorcycle takes a long time, and so do the chats in a workshop companion app. The Python backend runs `claude-opus-5-6` with compaction, the Claude API beta (`compact-2026-01-12`) that summarizes earlier context server-side at a default trigger of 150K input tokens. To keep things tidy, it saves the same string that it shows on screen as the assistant's turn.

That habit breaks compaction. The API returns a `compaction` block that has to be sent back on later requests, and a text-only history throws it away. Storage and display should be separate steps:

```python
# history: every block, including compaction
messages.append({"role": "assistant", "content": response.content})

# screen: text only
reply = next(block.text for block in response.content if block.type == "text")
```

The rule holds on every model that supports compaction: Fable / Mythos 5/5.1/5.2, Opus 4.6+ and Sonnet 4.6+.